# Design note: a status board for personal-account migrations built on the Compliance API

**Purpose.** The board shows one row for each attempt to migrate a personal Claude account into an organization, using activities from `GET /v1/compliance/activities`.

**Row key.** Rows are keyed on `account_migration_id`, a tagged ID such as `amig_...`. The ID from `account_migration_started` recurs on `account_migration_completed` or `account_migration_failed`. Three rules follow from how the API records these:

- A closing activity is not always recorded, so a row may stay open.
- A failure can arrive with no recorded start, so a failed activity is allowed to create a row.
- A retry has its own ID, so it becomes a new row.

**Failure labels.** The `failure_reasons` values on a failed activity map to display text. In the values, "source" refers to the personal account and "target" to the organization.

| Display text | Values |
|---|---|
| Not a migratable single-member personal account | `source_equals_target`, `source_not_personal_org`, `user_not_member_of_source`, `user_not_sole_member_of_source` |
| More data than a migration can move | `source_too_large` |
| Plan does not accept the migration | `target_not_enterprise_org` |
| No usable seat for the member | `target_membership_not_provisioned`, `target_membership_unassigned_no_seats` |
| Organization became inactive before finishing | `target_became_inactive` |
| Migration already happened | `already_member_of_target` |
| Same account is migrating in another attempt | `already_migrating` |
| Stopped by an error | `migration_failed` |
| Stopped by Anthropic staff | `anthropic_staff_action` |
| Reason not shared with the organization | `migration_blocked_redacted` |

The last row can represent any withheld reason, so the board does not guess at a cause for it.